# Worked example: setting `data_residency` on an Anthropic workspace in Terraform

In the Anthropic Terraform provider (public beta), the `anthropic_workspace` resource takes an optional `data_residency` argument with three nested fields. One names the region where workspace data is stored, and two govern inference geos, the geo values that inference requests use. Consider this configuration:

```terraform
resource "anthropic_workspace" "example_workspace" {
  name = "Workspace Name"
  data_residency = {
    workspace_geo          = "us"
    allowed_inference_geos = ["unrestricted"]
    default_inference_geo  = "us"
  }
}
```

**`workspace_geo = "us"`.** This field is the geographic region for workspace data storage. Its only available value is "us", which is also the default. It can be set only when the resource is created, and a plan that changes it fails.

**`allowed_inference_geos = ["unrestricted"]`.** The field is a list of strings naming the permitted inference geos. The API value "unrestricted" allows all geos, and Terraform writes it as the one-element list shown above. A list of specific geos is the alternative, and omitting the field gives 'unrestricted'.

**`default_inference_geo = "us"`.** A request that omits the parameter gets this geo. The choices are "global" and "us", and the default is 'global'. The value must be a member of `allowed_inference_geos`, unless that field is `"unrestricted"`, as it is here.

Had the whole argument been omitted, the workspace would have received `workspace_geo: "us"`, `allowed_inference_geos: "unrestricted"` and `default_inference_geo: "global"`. The example departs from those defaults only in its default inference geo.

Deleting lines later does not restore the defaults. Removing `data_residency`, `allowed_inference_geos` or `default_inference_geo` from the configuration keeps the current value, so this workspace would keep "us" as its default inference geo after that line is deleted.